**The 5-year retention period for Claude feedback**

Up to 5 years is how long Anthropic keeps a conversation in its secured back-end after a consumer Claude user (on a plan such as Free, Pro or Max) gives feedback on it. Storage is not limited to the rating itself: the whole related conversation is kept, with any content, custom styles and conversation preferences that belong to it. The action that triggers this storage is providing feedback through the thumbs up/down button.